With a rubric already written, an educator's next question is what kind of assignment or component lets students best show the competencies that the rubric emphasizes. Talking this through with an AI, and looking at where the assignment sits in the wider course structure, are steps in a Teaching AI Fluency exercise on Claude Academy named "Assignment Architecture."